An on-call guide for a street-food festival app needs one more row: what to do when Anthropic's bucket check fails and gives no named cause.

The check is the Admin API's activate request for an External Storage, Anthropic's record of a Google Cloud Storage bucket in customer-owned storage for Enterprise Frontier Safeguards (beta) on Claude Platform. Two of its errors arrive without `error.details.error_code`, and the HTTP status separates them.

- **400:** Anthropic refused the bucket's region, project number, or bucket name. Read the error's `message`, which states the remedy.
- **503:** Anthropic couldn't run its check. Send the request again in a few minutes, and contact your Anthropic account team if the error continues.

The request that attaches the bucket to a workspace can return that same 503, and it is handled the same way.